Simpler building and maintenance of apps, for knowledge workers as well as developers, is the benefit Anthropic attributes to two properties of desktop apps made from Claude artifacts: editing the artifact updates the app automatically, and the app is able to use Claude along with the user's connectors. That access draws on the plan, since the app's requests to Claude are counted toward its usage limits. These apps are created with the "Install as app" beta feature in Claude for Mac and Windows.